# Five misconceptions about async tools and other Messages API features

Async tools let a Claude tool call receive a running result while it works and a late result afterward, with a wait tool for Claude to wait on calls. These beliefs cause bugs.

**"The API ignores a listed fallback model that can't handle async tools."** It rejects the request. When a request has the wait tool, a running result, or a late result, each model in `fallbacks` must support async tools, or the response is a 400 error. Client-side fallback models need the same support.

**"`fallbacks: "default"` always finds a substitute."** In those same requests, the API skips fallback models that lack async tool support. The refusal stands if no fallback model is left for its category.

**"The API accepted my late result, so the timing was fine."** After a response with an unfinished server tool or MCP connector call and `stop_reason` `pause_turn`, a late result is accepted, yet Claude might take it for text in the other tool's output, tell the user, and wait. Return the paused response with no `user` message, and deliver the late result after the next response that isn't paused.

**"Every `tool_use` block can get a running result."** With programmatic tool calling, a block whose `caller` field names code execution came from Claude's code. That call can't be async and needs a final result. A late result for another call may share the message.

**"Removing a definition is how to stop calls to a custom tool."** Keep the definition and use a `tool_removal` block. Mid-conversation tool changes are in beta. On a model without them, reply to further calls with a `failed` result stating that the tool is no longer available.